At a local developer meetup, the author of a houseplant-care app is giving a lightning talk about how she built it on Claude. One slide lists properties of the API she calls. She has seen a label about data not being kept and has drafted the bullet "always applies, all models."

The label refers to zero data retention (ZDR), and her bullet overstates it. The Claude Messages API is ZDR eligible, and the eligibility covers standard API calls for generating Claude responses, which is the kind of call her app makes. It comes with an exception: restrictions apply to Covered Models.

An accurate bullet keeps both halves: "Standard Messages API calls that generate Claude responses are ZDR eligible; restrictions apply to Covered Models." Before telling the audience how this affects her own app, she checks whether its model is one of the Covered Models.